Dial 110 for police or 119 for ambulance and fire in Tokyo, 999 in London, and 911 in San Francisco: these are the local emergency numbers for the three cities hosting Code with Claude 2026, in Japan, the United Kingdom and the United States respectively. They are meant for life-threatening emergencies, when local authorities should be contacted at once, according to the Code with Claude Code of Conduct.